The `gcp_service_account_key` auth type of a Claude Tag Bundle credential sends an access token that Claude Tag gets with a Google Cloud service-account key. In the Claude API's beta Create Bundle Credential body, `key` is a string holding the service account's JSON key file and is never returned. `scope` holds one or more OAuth scopes separated by spaces. The optional `subject` is the email address of a Google Workspace user to act as; null acts as the service account.

```json
"auth": {
  "type": "gcp_service_account_key",
  "key": "<JSON key file contents>",
  "scope": "<scope-1> <scope-2>",
  "subject": null
}
```